**Scrolling through hundreds of directory groups**

An identity administrator at a large federal bureau works in the Claude for Government Admin Console, the interface where administrators manage settings and members. Picking a directory group used to mean scrolling a very long dropdown, so she kept a text file noting roughly where her bureau's groups sat.

Release 2026.12.16.1 improved the Admin Console's lists of seat tiers and directory groups. Long dropdowns gained a search box, so she can type part of what she wants instead of scrolling. The tiers and groups that her organization uses come first.

The **Tiers** page changed as well. If she is looking for a tier that her organization has no seats on and doesn't see it, she uses the switch below the list, which shows those tiers.